A single UPC, EAN or ISBN code as an SVG, a label for a shipping case, a sign with a QR code on it, or a Wi-Fi card: each of these can be made in Claude through one marketplace plugin. That plugin is Barcode Generator. Although it is presented first as a way to print barcode labels with names and prices from a list of items, these four one-off items are also within its scope.